**Matching the `message` field of the prefix check error**

The `message` field is how code must recognize the Claude API thinking prefix check error on preserved-thinking models such as `claude-opus-5-5`. This is an exception to the general advice against matching error text. Every 400 has the type `invalid_request_error`, and this one has no `error.details.error_code`, so neither field identifies it. Match on this text alone, because the rest of the message can change:

```text
The block is bound to a different conversation
```